**The Agent SDK message stream and system reminders**

The message stream of the Claude Agent SDK, meaning the messages your code receives from `query()`, does not include system reminders. System reminders are text that Claude Code adds to the conversation during a session, such as CLAUDE.md contents or hook output. Because the stream leaves them out, printing or storing the SDK messages won't show what Claude saw. The way to view reminders is to log the requests Claude Code sends, using either raw request logging or a gateway you control that records request bodies.